The Kubernetes MCP Server is an entry in the Claude plugin marketplace on claude.com. Its one-line summary reads "MCP server for interacting with Kubernetes clusters via kubectl". An MCP server exposes a set of tools that Claude can call, and this one can connect to a Kubernetes cluster and manage it. The work goes through kubectl, the command-line tool for Kubernetes.